**The `agent` parameter of `POST /v1/sessions`**

`agent` is the required agent identifier on Create Session, the beta Claude API endpoint for Managed Agents sessions. In its short form it is a plain agent ID string, which pins the agent's latest version for the session. It can instead be an `agent` object with both id and version specified, which selects that specific version. The short form, with placeholder IDs:

```json
{
  "agent": "AGENT_ID",
  "environment_id": "ENVIRONMENT_ID"
}
```